Route setters at a climbing gym put up new walls every week, and someone has to invent a name and a one-line blurb for each climb. The gym's member portal is a Ruby project, so its developer wants to ask Claude Opus 5.6 from there.

Anthropic's Ruby SDK is the `anthropic` gem on RubyGems, and one command adds it to the project:

```bash
bundle add anthropic
```

After `require "anthropic"`, the client is built with `Anthropic::Client.new`. The method `client.messages.create` receives the model constant `Anthropic::Model::CLAUDE_OPUS_5_6`, a `max_tokens` value and a `messages` array in which each entry has a `role` and a `content`. It returns a message object, and Claude's reply is found in `message.content`.

```ruby
require "anthropic"

client = Anthropic::Client.new
message = client.messages.create(
  model: Anthropic::Model::CLAUDE_OPUS_5_6,
  max_tokens: 1024,
  messages: [{ role: "user", content: "Name an overhanging climb with purple holds." }]
)
puts(message.content)
```